**Feature Dev: building a feature in seven phases**

Feature Dev is a plugin in the Claude marketplace, listed at claude.com/marketplace/plugins/feature-dev. The listing describes it as a comprehensive feature development workflow that comes with specialized agents for three jobs: exploring a codebase, designing architecture, and reviewing quality.

The plugin's central idea is order. A developer with a feature request could begin writing code at once; Feature Dev holds that step back. It first leads the user through understanding the code that already exists, then through clarifying what the feature must do, then through a deliberate architecture design, and it places quality reviews both before and after implementation. The listing calls this a structured 7-phase workflow for building features systematically.

The seven phases run in this sequence:

1. Discovery
2. Codebase exploration
3. Clarifying questions
4. Architecture design
5. Implementation
6. Quality review
7. Final summary

Implementation sits fifth. Four phases come before it, and they are spent learning the codebase, settling requirements and choosing a design. Two phases follow it: a review of the result and a summary of the work.

The plugin is driven by a slash command, a command typed with a leading slash. Entering `/feature-dev` followed by a description of the desired feature starts the workflow with that goal in hand, while `/feature-dev` entered alone starts the guided workflow without one. In either case the plugin walks the user through the same seven phases.